**Tokens under one cent are left out of TRES balance validation**

A token priced below $0.01 will not appear in any report comparing TRES Finance balances with DeBank. The cutoff, written `price < $0.01`, catches tokens whose price is zero, tokens whose price is null, and micro-cap tokens. Their absence is the work of the price filter, one of the caveats set out by the tres-asset-balance-validation skill in the TRES Finance plugin for Claude Code.